SEP-2577, the Model Context Protocol (MCP) proposal created 2026-04-14, described what happens once Roots, Sampling and Logging have been removed, which it allowed in specification versions released more than one year after the deprecating version. Access then depends on the negotiated protocol version. Implementations that negotiate an older version including the features still reach them through that version's schema, and implementations that negotiate a version that removed them no longer have access.